New hires at Fatima's company keep picking the wrong option on Claude Code's sign-in screen, and those who choose correctly mistype the address of the company's gateway. She wants both choices made for them.

Two settings cover this. `forceLoginMethod` restricts login to claude.ai, Claude Console, or a cloud gateway. `forceLoginGatewayUrl` sets the gateway URL the login screen connects to. Their scopes differ. `forceLoginMethod` can go in any settings file: user (`~/.claude/settings.json`), project (`.claude/settings.json`), local (`.claude/settings.local.json`), or managed. `forceLoginGatewayUrl` can go only in user or managed settings, so a project or local file is no place for it. Fatima puts both in the managed settings her company deploys, a location that each key accepts.